**Sizing at ingestion**

Sizing at ingestion means fitting tool results, documents and images to their budget before the first Claude API request that carries them: truncate the output, downscale the image, count the tokens. After that request, the content is never modified. This keeps reasoning valid on preserved-thinking models such as Claude Fable 5.2, which check `thinking` blocks against earlier messages. Trimming needed later goes through server-side context editing (tool-result clearing, thinking clearing) or server-side compaction, neither of which counts as an edit.